**Q: Resuming a paused turn gave me a 404 on my message thread. Should the half-finished reply be dropped when I resend everything?**

Keep it. Message threads (Messages API beta, header `message-threads-2026-08-12`) are best-effort server-side storage: a thread expires 5 minutes after its last request, and a 404 `thread_not_found` doesn't say why it happened. Normally you resume `pause_turn` with a continue request from the paused response's `id` and `"messages": []`. When that request returns a 404, replay instead.

A replay is a new create request, `"thread": {"type": "create"}`, holding the full conversation from your own copy along with `system` and `tools`. Include the paused response in `messages`, which means your code should save it when it arrives. Don't add a new `user` message after it, since the turn is still paused.